**`limit` on List Files (Claude API)**

`limit` is an optional numeric query parameter of the Claude API's List Files endpoint, `GET /v1/files`. It sets the number of items returned per page. When a request omits it, the default is `20`. The minimum accepted value is `1` and the maximum is `1000`. It cannot be combined with the `ids[]` parameter, which selects files by ID. This request asks for a page of 100 files:

```bash
curl "https://api.anthropic.com/v1/files?limit=100" \
    -H 'anthropic-version: 2026-10-21' \
    -H "Authorization: Bearer $ANTHROPIC_API_KEY"
```